**Do `tool_addition` and `tool_removal` each have their own beta, or is it one flag?**

One beta covers both: `mid-conversation-tool-changes-2026-07-01`. The two blocks announce that a tool has arrived or been withdrawn, and in the Claude API they travel inside a `role: "system"` message appended to the conversation, which keeps earlier thinking blocks valid on models with preserved thinking. The system message itself isn't what needs the beta. On Claude Fable 5.2 you can append a plain mid-conversation `role: "system"` message without enabling any beta. A beta comes into play only when the message uses `clear_at`, the field that scopes it to a single turn and has a separate beta, or when it carries one of these tool-change blocks.